`terraform destroy` is the obvious way to destroy an `anthropic_beta_claude_tag_slack_channel` resource, but two edits to the configuration have the same effect: deleting the resource block, and changing the `slack` argument that holds Slack's workspace and channel IDs. All three remove the channel from Claude Tag, and its sessions and memory go with it. You can't reverse the removal. While the resource's `deletion_protection` argument is `true`, the plan for each of the three fails. The Claude Tag API is in beta for Claude Enterprise organizations only.